**We have no choice but to rename a Claude Code plugin that's already published. How do we avoid breaking everyone who has it?**

Use the `renames` map in your marketplace file, `.claude-plugin/marketplace.json`. Each existing install is recorded under the plugin's old name, and the `renames` map lets those installs migrate. Without it, they fail with this error:

```
Plugin "<name>" not found in marketplace
```

Reserve this for cases where the rename really is unavoidable, since the general rule is never to change a published plugin's `name`. When the goal is only a different label for users to see, change `displayName` in `plugin.json` and leave `name` as it is.